**Which event type should my error handler look for?**

*I'm writing triage code for Claude Managed Agents. When a run goes wrong, is there a specific thing to search the session's events for, or do I have to infer failures from the message text?*

Search for `session.error`. A Managed Agents session (the product is in beta, with the header `managed-agents-2026-04-01`) reports its errors as events of that type, so the event history is a good place to check when a run misbehaves.

You can also look by hand in the Claude Console's session viewer, which is open to Developers and Admins. Its Inspector side panel has an **Events** tab that lists every raw event on the current thread in the order the server sent it. Select a `session.error` event there to read its JSON.